Eighteen tools give Claude access to a user's health records through one marketplace connector. Sixteen have names starting with `get_`: `get_allergies`, `get_care_team`, `get_claims`, `get_coverage`, `get_document_content`, `get_documents`, `get_financial_summary`, `get_health_summary`, `get_immunizations`, `get_labs`, `get_medications`, `get_patient`, `get_problems`, `get_procedures`, `get_visits` and `get_vitalsigns`. The remaining two are `fhir_read` and `find_in_record`. This tool set belongs to Flexpa, the health records connector listed in the Claude marketplace.